An operations director at a logistics company has to decide which AI needs a ready-made product can cover and which call for something built specially, and does not want to maintain more software than necessary. Blank Metal, an AI-native engineering firm, explained how it approaches that choice for clients in a Claude customer Q&A. Chief Revenue Officer Elli Rader said the firm pays particular attention to what comes off the shelf from Claude and digs deep into what needs deep customization. Rader gave the goal two parts. The first is helping clients effectively use what they can without having to build and maintain a lot themselves. The second applies when "off the shelf" isn't enough: Blank Metal then helps clients build tools and products that are hyper-specific to their unique needs.